A tech lead at a game studio has three requests on a whiteboard: one rule Claude should never be without, one release routine needed only occasionally, and one check that should fire by itself. He assumed a single setting would handle all three.

Claude Code splits them up, because its extensions plug into different parts of the agentic loop. They run along a range. At one end is always-on context that Claude sees every session, which is where CLAUDE.md sits and where the standing rule goes. In the middle are on-demand capabilities that either the user or Claude can invoke, such as a skill called with `/deploy`, which suits the release routine. At the far end is background automation that runs on specific events; a hook, for instance one running ESLint after every file edit, covers the automatic check.